**Q: I use Claude Code in the Desktop app, not the terminal. I assume the CLI error messages and fixes don't apply to me?**

They do apply. The Desktop app and cloud sessions both wrap the same Claude Code CLI that you would run in a terminal, so runtime errors and their recovery commands carry over between all three surfaces.

One category is different: wrapper and IDE errors. The program that launches Claude Code prints those, not Claude Code itself, so they are not shared across the CLI, the Desktop app and cloud sessions. For other problems peculiar to one surface, check the troubleshooting section on that surface's own documentation page.